A freelance designer is about to ask Claude Code for a booking page. He senses that his request leaves things out but cannot say which kinds of things.

The author of "A field guide to Claude Fable 5" breaks a problem down in 4 ways when bringing it to Claude:

- **Known Knowns** are essentially what is in the prompt, the things the person tells the agent they want.
- **Known Unknowns** are what the person hasn't figured out yet and is aware of not having figured out.
- **Unknown Knowns** are so obvious that the person would never write them down, but would recognize them on sight.
- **Unknown Unknowns** are what the person hasn't considered at all, including how good something can be.

The designer can go through the four categories in turn, asking of each what belongs in it for his booking page.